An alert that pages an engineer every time a Claude Managed Agents session ends will also go off for sessions that finished normally. The webhook for a session's end covers completion as well as error, and its type is `session.status_terminated`. A transient error does not end the session: it retries automatically, and Anthropic reports that with `session.status_rescheduled`. Counting starts needs similar care, since the webhook for agent execution kicking off, `session.status_run_started`, is sent on each transition to `running`. One session can therefore produce it more than once.